Turning a generated JSON configuration into a Claude Code plugin agent file is a field-by-field copy. The frontmatter at the top of the file takes `name` from `identifier` and `description` from `whenToUse`, while the Markdown beneath the frontmatter is the text of `systemPrompt`. The identifier also names the file, so `code-quality-reviewer` is saved as `agents/code-quality-reviewer.md`. The plugin-dev AI-Assisted Agent Generation Template writes the general path as `agents/[identifier].md`.